**dd-checklist: red flag summary**

Step 4 of the dd-checklist skill, from the private-equity plugin in Anthropic's anthropics/financial-services repository, tells Claude to maintain a running list of red flags discovered during diligence. Each entry records five things: what was found, which workstream it belongs to, its severity, the mitigant or path to resolution, and the impact on valuation or deal terms. Severity takes one of three levels: deal-breaker, significant or manageable.